**`claude_proj_file_` IDs change on every save**

`claude_proj_file_` IDs identify files in claude.ai's new projects experience, where a project is one ongoing conversation that Claude coordinates. They aren't stable: each save of a file assigns it a new ID. From then on, the Claude Compliance API, available to Claude Enterprise organizations, returns 404 for the previous ID. That status doesn't mean the file is gone. Calling List project attachments again provides the ID that is current.